**Q: My AI-assisted creative projects are going fine so far, honestly. Is there anything that could creep up on me over time that I wouldn't notice right away?**

Claude Academy's AI Fluency for Creative Work course names two long-term pitfalls of using AI in creative practice: convergence and skill atrophy. It sets them apart from the immediate pitfall, which is turning to AI when you do not yet know what you want. The Delegation and Diligence lesson identifies these pitfalls while building your ability to tell when to delegate and when to step back and leave AI out of the task.